A logistics firm audits freight invoices with self-hosted Claude Managed Agents on a Kubernetes cluster. At month end, its agent starts well over a hundred invoice checkers together. The platform engineer knows the servers need more CPU and memory and is looking for the place to declare it.

These checkers are agents from dynamic workflows, the beta feature where an agent's script starts many agents and combines their results. On Kubernetes, the sizing belongs in the server values file, under `server.resources`. Two values are set there:

- `requests.cpu`, for the CPU
- `limits.memory`, for the memory

With the default `scheduler.max_concurrent_turns`, each server runs up to 128 workflow agents at once. When runs often approach that number, the target for each server is 4 vCPUs and 8 GiB of memory, with 1 GiB more if the firm uses the Files API.